# Worked example: showing remote video with the Canvas API

A developer using the Zoom Video SDK for Windows wants remote video drawn in an app window. The steps follow the API reference in the partner-built Zoom plugin (anthropics/knowledge-work-plugins).

**The core classes involved.** `sdk` points to `IZoomVideoSDK`, the main singleton for session creation, callbacks and features. `getSessionInfo()` returns `IZoomVideoSDKSession`, the session information interface. Each participant is an `IZoomVideoSDKUser`, and callbacks for session events come through `IZoomVideoSDKDelegate`. The fifth core class, `IZoomVideoSDKUserHelper`, handles user management and is not needed here.

**The code.** The reference says to subscribe in `onUserVideoStatusChanged`, not in `onUserJoin`, where video may not be ready.

```cpp
void onUserVideoStatusChanged(IZoomVideoSDKVideoHelper* helper,
                               IVideoSDKVector<IZoomVideoSDKUser*>* userList) {
    IZoomVideoSDKUser* myself = sdk->getSessionInfo()->getMyself();
    for (int i = 0; i < userList->GetCount(); i++) {
        IZoomVideoSDKUser* user = userList->GetItem(i);
        if (user == myself) continue;
        IZoomVideoSDKRawDataPipe* pipe = user->GetVideoPipe();
        if (pipe) {
            ZoomVideoSDKVideoStatus status = pipe->getVideoStatus();
            if (status.isOn) {
                IZoomVideoSDKCanvas* canvas = user->GetVideoCanvas();
                canvas->subscribeWithView(hwnd, ZoomVideoSDKVideoAspect_PanAndScan, ZoomVideoSDKResolution_Auto);
            }
        }
    }
}
```

**The status test.** In `ZoomVideoSDKVideoStatus`, a true `isOn` means video is transmitting, so subscribing is safe. A false `isOn` calls for unsubscribing or skipping, and this loop skips. The second boolean, `hasSource`, is true when a camera is available; false means the user has no camera.

**Rendering.** With the Canvas API, the SDK renders straight to the window identified by `hwnd`, and the app performs no YUV conversion.

**Pacing.** If the loop triggers the subscribe failure `ZoomVideoSDKSubscribeFailReason_TooFrequentCall` (value 6), the reference's fix is to put `Sleep(200)` between subscribe calls.